**Q: My captured Zoom frames look garbled on Windows. I believe the U and V planes are each a quarter size, not half. Can you confirm, and what else should I look at?**

That is correct: U and V are each quarter size, not half size. The Zoom plugin's raw video capture guide, in Anthropic's knowledge-work-plugins repository, includes this in its checklist for corrupted-looking frames from the Zoom Windows Meeting SDK. The other items are:

- The data is treated as YUV420 (I420), the format in which the SDK provides raw video, and not as RGB.
- The buffer size is `width * height * 1.5` bytes. A 1280x720 frame is 1.38 MB.
- The planes are written and read in the order Y, U, V.
- Rotation is handled correctly.